**Q: Say my agent has launched some slow work in a Claude Managed Agents session with async tools and has nothing else to do. What wakes it up, and what can it do next?**

Three things end the wait: a script gives output, a script ends, or a message arrives. Scripts are the short programs that the agent writes to call its tools when async tools (beta) are enabled, and Anthropic's servers run them. After any of those three events, the agent has three options. It can respond, start additional scripts, or go back to waiting. A message you send during a long deploy therefore ends the wait without the deploy having to finish first.